The scope `read:compliance_org_data` comes from the Compliance API, where it covers effective settings and organization metadata: names, types, roles, and groups. It also works on the Plugins API for Claude Enterprise organizations, granting each `GET` endpoint for as long as the Compliance API is on. A Compliance Access Key with the scope thus needs no second key to read plugins. Writes and marketplace validation stay outside what it grants.